For three sprints, a team has been trimming the prompt of its Claude-powered customer-support bot. Each round saves nothing visible, and each retrospective ends with someone proposing one more pass of edits.

What the team lacks is a stopping rule. In an eval-driven cost-reduction search, a falsifier is pre-registered before the prompt-cleanup round: a written condition that, if met, proves the approach is spent. The wording is: "if the cleaned prompt does not come in under a named cost bar, the prompt lever is exhausted here, say so."

To apply it, the team picks the cost bar, writes the statement down before running anything, and then runs the cleaned prompt on the frozen model against their eval. If the cost misses the bar, they record that finding and close the prompt lever. A no-win then ends the work with a result, where an unregistered miss invites another futile round.